Omitting an unknown detail is the safe move when creating a Claude Platform user profile for an end customer. Say the customer's entity type is still a mystery at sign-up: skip `entity_type` rather than sending a stand-in. A stand-in could be overwritten with another value later, yet it could not be removed to leave the field blank. That replace-but-not-clear rule governs everything stored in `external_user_details`.